**Which shell commands does `/commit-push-pr` list as allowed tools?**

Six Bash patterns appear in the `allowed-tools` field of the frontmatter, the settings block at the top of the command file in Anthropic's commit-commands plugin:

```
allowed-tools: Bash(git checkout --branch:*), Bash(git add:*), Bash(git status:*), Bash(git push:*), Bash(git commit:*), Bash(gh pr create:*)
```

Five of them cover git: `Bash(git checkout --branch:*)`, `Bash(git add:*)`, `Bash(git status:*)`, `Bash(git push:*)` and `Bash(git commit:*)`. The sixth, `Bash(gh pr create:*)`, covers the command that opens the pull request. The list lines up with the job that `/commit-push-pr` sets for Claude, which is to branch if on main, commit, push and open a PR.